A Claude Code plugin with the id `my-helper@skills-dir` is what loads in the next session after scaffolding a plugin called `my-helper`, provided an administrator hasn't blocked skills-directory plugins. Its files sit in `~/.claude/skills/my-helper/`, and its manifest `name` matches that directory name. The shell command that creates it is `claude plugin init`, also spelled `claude plugin new`. No flag lets you choose a different destination.

```bash
claude plugin new my-helper
```